**Q: Every Claude Security scan warns about restoring `.git/config`, and editing a PR title triggers a very short run. I've been ignoring both. Is that OK?**

Yes, with one condition on the second. In the Claude Security GitHub Action, each scan shows this warning, and it needs no action:

```
The session changed files that later steps trust, so they were restored: .git/config
```

A short run after an edit to a pull request's title or description also needs nothing from you, provided that its summary links a review. In that case the run repeats the verdict of the linked review. The reassurance depends on that link, so look at the job summary before dismissing the run.